**Q: I just finished Claude Tag setup and it never asked about Google Drive or BigQuery. Did I skip a screen?**

You didn't miss anything. The setup flow for Claude Tag, which is Claude working in your team's Slack channels on a Team or Enterprise plan, doesn't ask for your team's other tools. It covers pairing Slack, the Claude GitHub App if your GitHub organization doesn't have it yet, usage credits, and launch. You give Claude Tag access to tools such as Google Drive or BigQuery after launch, from claude.ai's Organization settings › Products › Claude Tag. In those tools Claude Tag works with its own account, so it acts as itself and not as you or whichever colleague tagged it in the thread.